**Our cluster's Service range is `100.64.12.0/22`. Steps to let the MCP tunnel proxy reach it?**

In the Claude Enterprise MCP tunnel stack, list the narrowest range that covers the address under `upstream.allowed_ips` for `mcp-proxy`. Your list replaces the defaults, so include the private ranges that your other servers still use:

```yaml
upstream:
  allowed_ips:
    - 10.0.0.0/8
    - 100.64.12.0/22
```

On Helm, indent these lines under `gateway.config` in `values.yaml`. On Docker Compose, they go at the top level of `config/mcp-proxy.yaml`. If an `upstream` key already exists, merge the lines into it and don't create a second one. Finally, apply the change so that the ranges are put in use.